March 2, 2026 is the start date for a Zoom authorization rule: from then on, an app has to be authorized before it can join a meeting outside its own account. Developers building on the Zoom Meeting SDK for Linux can find this date in the 2026 authentication update of the Meeting SDK Linux reference, which ships with the partner-built Zoom plugin for Claude in the anthropics/knowledge-work-plugins GitHub repository.